The `review-pr` command of the pr-review-toolkit plugin ends with notes describing its review agents. According to those notes, the agents run autonomously and return detailed reports, and their results carry specific file:line references that point to a file and a line in it. The notes also state that the agents use models appropriate to their complexity and that all of them are available in the `/agents` list.